600+ is the endpoint count that the Zoom plugin for Claude gives, in its `build-zoom-rest-api-app` skill, for programmatic management of Zoom. Meetings, users, webinars, recordings and reports are the resources it lists by name, and it extends the claim to all Zoom platform resources. The interface that offers these endpoints, and that server-side integrations are built against, is the Zoom REST API.